**Quick check before we route traffic: can requests containing patient health details go through an Enterprise Frontier Safeguards workspace?**

No. Protected health information (PHI) must not be sent to any workspace that uses Enterprise Frontier Safeguards (EFS), the beta Zero Data Retention offering for Claude's most capable models. EFS is not a HIPAA-eligible service, and a Business Associate Agreement (BAA) with Anthropic does not cover it.

The restriction also shapes who gets access. On Claude Platform, accepting the EFS terms gives access only to organizations that don't process PHI. That rule is the same for an organization with a BAA and for one without, so a signed agreement is not a way around it.